**Adapting the model switch to an agent with no geo pin**

For an agent that needs a new model and a chosen effort level but no pin on where inference runs, leave `inference_geo` out of the object. Retrieve the agent first, since the request uses its `id` and `version`. Here `agent` holds that retrieved agent:

```python
updated_agent = client.beta.agents.update(
    agent.id,
    version=agent.version,
    model={"id": "claude-opus-5-6", "effort": "medium"},
)
print(updated_agent.model)
```

An agent that should be pinned would add an entry such as `"inference_geo": "us"`, and `"speed": "fast"` preserves fast mode where the model supports it. The call is the Python SDK's `client.beta.agents.update()` for Claude Managed Agents (beta).